An auction house feeds hundreds of lot descriptions to Claude before each sale. The C# developer keeps a hand-made counter to guess how many requests are left and would rather print the number that the Claude API itself reports.

That figure is in a response header. With the Anthropic C# SDK, make the call through `WithRawResponse` to get the HTTP response, then use `TryGetHeaderValues`. It takes the header name, serves as an `if` condition, and delivers the values through an `out` parameter, which `string.Join` turns into one line.

```csharp
using System;
using Anthropic;
using Anthropic.Models.Messages;

AnthropicClient client = new();

using var response = await client.WithRawResponse.Messages.Create(new MessageCreateParams
{
    Model = "claude-opus-5-6",
    MaxTokens = 1024,
    Messages = [new UserMessageParam { Content = "Describe lot 42: oak writing desk." }],
});

if (response.TryGetHeaderValues("anthropic-ratelimit-requests-remaining", out var values))
{
    Console.WriteLine(string.Join(", ", values));
}
```